**Q: I assumed Anthropic's prompt generator wraps every single variable in XML tags. Is that how it works?**

Not every one. Variables are input fields where custom data can be inserted, and templates from the Anthropic Console prompt generator often place them between XML tags, following the best practice of clearly delineating the different parts of a prompt. Anthropic's May 20, 2024 example, a template for translating code to Python, treats its two variables differently:

```
Your task is to translate a piece of code from another programming language into Python.

Here is the code to translate:

<code>
{{CODE}}
</code>

The code is written in {{LANGUAGE}}.
```

The longer and more ambiguous `{{CODE}}` variable sits inside `<code>` tags, while the simple `{{LANGUAGE}}` variable is placed inline.